A vice president of engineering is preparing a short briefing for department heads who want to know where AI that carries out multi-step programming work is commonly put to use. She needs a compact list of examples.

Anthropic's article "How to scale agentic coding across your engineering organization" names four common applications of agentic coding tools:

- **Legacy system modernization:** helping migrate older codebases to current platforms.
- **Faster onboarding:** new engineers query codebases directly to understand them.
- **Incident response assistance:** SRE and DevOps teams build agents that help diagnose and address common operational issues.
- **Broader technical participation:** product managers explore codebase constraints, and designers create working prototypes from mockups.

Her briefing should carry the article's caveat as well. It calls these four applications starting points rather than exhaustive possibilities, so the list doesn't mark the limits of what the tools are used for.